The keepers at an aquarium want Claude to adjust feeding plans through a tool server that sits on the internal network. Its developer skipped a login step, reasoning that the encrypted connection to Anthropic made one unnecessary.

With an MCP tunnel in Claude Enterprise, each protection layer has its own job. The tunnel client's outbound connection and the TLS session to the proxy guard the path into the network. The third layer, OAuth sign-in on each MCP server, is the one that prevents unauthorized use of MCP tools by traffic that has already reached the server.

The developer should require OAuth on the feeding-plan server and on every other tunneled MCP server, following the [MCP authorization specification](https://modelcontextprotocol.io/specification/2025-11-25/basic/authorization). One more check remains: some setups also need OAuth sign-in set up through the tunnel.